**MCP sampling removes API keys from the server**

Sampling is the Model Context Protocol (MCP) feature through which a server has its connected client call a language model like Claude. An MCP server built on sampling needs no API keys or other credentials for Claude. It also has no need to integrate with language models directly. The result is a less complex server, since the model call is made on the client side.